Greyed-out or absent inference geography menus in the Claude Console may point to a role that cannot make the change, and an organization admin should then be asked to do it. For someone with a suitable role, the edit is short: select the workspace, choose the permitted geos under **Allowed** and the fallback under **Default** in the **Inference geo** area, click **Save**, and click **Confirm**. All of this happens on the Data residency page at `platform.claude.com/data-controls/residency`. Workspaces on Claude Models on Google Cloud (Anthropic managed) show both values as read-only.